# Empty, null and zero in `anthropic_effective_spend_limits`: a comparison

Blank-looking values mean different things in different fields of `anthropic_effective_spend_limits`, the Anthropic Terraform provider's data source for members' effective spend limits and spend.

| Field | Value | Meaning |
|---|---|---|
| `period` argument | omitted | One row is returned per period for which each member resolves a spend limit. |
| `period` argument | empty list | Nothing matches. |
| `user_ids` argument | empty list | Nothing matches. |
| `items.amount` | `null` | No limit applies for that row's `period`. |
| `items.period_to_date_spend` | `"0"` | The spend reading may be temporarily unavailable. |
| `items.auto_raise` | `null` | The row's `source` is not the member's own per-user limit (type `user`), or that limit has no automatic raise. |
| `items.actor.user_actor.email_address` | null | The account is unavailable or has been deleted. |
| `items.actor.user_actor.name` | null | The account is unavailable, has been deleted or has no name set. |

When populated, `period` restricts the report to the listed limit periods, and `user_ids` restricts it to up to 100 members named by tagged user ID (`user_...`).

A `null` amount does not show that a member is uncapped overall, since every period resolves on its own and a different one may still impose a limit. A present `amount` is a non-negative integer decimal string in the minor unit of `currency`, meaning cents for USD. `period_to_date_spend`, the spend so far in the current period, uses the same unit but may have up to three decimal places, as in `"12050.5"`, because metered usage is not rounded to whole cents.

A missing email address does not prove deletion. The `deleted` flag is true only when the underlying account has been deleted.